Before launch, a tester for a recruiting-email assistant wants to simulate the case where Claude declines a request. His mock response is an improvised object with a made-up flag, delivered whenever the test happens to send it.

A mock like that tests nothing real, because a refusal response on the Claude API has a defined set of fields and documented timing for when the refusal arrives. The Refusal responses reference gives both. The tester rebuilds the mock from the documented fields and delivers it at the point when a refusal is documented to arrive. The assistant's production code then reads those same fields to recognize a refusal, and its handler is placed so that it is ready when a refusal can come in.